Each time a nonprofit theater hires a guest performer, its general manager, Luis, repeats the same sequence of contract steps by hand. He asks whether Claude can be linked to tools for starting such a process and seeing which runs exist.

The Docusign plugin for Claude includes four workflow tools, the last four of the 24 tools on its Claude marketplace page:

```
getWorkflowsList
getWorkflowTriggerRequirements
triggerWorkflow
getWorkflowInstancesList
```

Their names refer to a list of workflows, the requirements for triggering a workflow, the trigger itself, and a list of workflow instances. Three begin with "get", and `triggerWorkflow` is the exception. The listing's description also mentions workflows, saying that users can "create automated workflows that keep your business moving faster and with less friction." Luis can add the plugin through the "Add to Claude" button at claude.com/marketplace/plugins/docusign.